For entities outside HIPAA, a legal review of a health launch looks at the FTC Health Breach Notification Rule, while HIPAA itself is raised if the company is a CE or BA. State health-privacy laws are also on the list, namely WA MHMDA, NV SB 370 and a CT HIPAA-analog, as is FDA SaMD / clinical decision support / general wellness exemption. The launch-review skill of the product-legal plugin in Anthropic's claude-for-legal repository groups these four items as its health sector overlay.